# Code review: organization identifiers in parent-organization activities

The change under review extracts the affected organization from activities returned by the Claude Compliance API endpoint `GET /v1/compliance/activities`. The submitted Python was:

```python
FIELD = {
    "parent_organization_child_attached": "attached_organization_uuid",
    "parent_organization_child_detached": "detached_organization_id",
    "parent_organization_centralized_management_organization_updated": "target_organization_id",
    "parent_organization_centralized_management_setup_updated": "nominated_via_organization_id",
}
org = activity[FIELD[activity["type"]]]
```

**The first row is correct.** `parent_organization_child_attached` records an organization being attached to a parent. `attached_organization_uuid` holds the attached organization's UUID, and `parent_organization_id` is the parent it joined.

**The other three rows read deprecated fields.** Each has a UUID replacement:

- `detached_organization_uuid` replaces `detached_organization_id` on `parent_organization_child_detached`, the activity for an organization leaving its parent.
- `target_organization_uuid` replaces `target_organization_id` and identifies the organization whose approval of the Centralized Management setup changed.
- `nominated_via_organization_uuid` replaces `nominated_via_organization_id` and identifies the organization through which an administrator was proposed. It goes with the action `nominee_added`.

**A plain rename would break on older history.** None of the three UUID fields is set on events recorded before that field existed. The code should prefer the UUID and fall back to the deprecated value. The deprecated values look like "org_01HX...", so the result should say which kind of identifier it holds.

Suggested revision:

```python
STEM = {
    "parent_organization_child_attached": "attached_organization",
    "parent_organization_child_detached": "detached_organization",
    "parent_organization_centralized_management_organization_updated": "target_organization",
    "parent_organization_centralized_management_setup_updated": "nominated_via_organization",
}

def affected_org(activity):
    stem = STEM[activity["type"]]
    if activity.get(stem + "_uuid"):
        return ("uuid", activity[stem + "_uuid"])
    if activity.get(stem + "_id"):
        return ("deprecated_id", activity[stem + "_id"])
    return None
```

The `None` return matters for setup activities, where both nominated-via fields are optional and nullable.